**The skeptic agent**

A skeptic agent is the adversarial check in the Claude Cookbook's fact-check example, a Claude Code dynamic workflow in which a script written by Claude coordinates subagents. The SKEPTIC stage assigns one skeptic to every claim that a verifier agent marked "confirmed". That skeptic re-reads the cited document and tries to refute the confirmation. When it finds that the citation does not actually support the claim, the verdict changes to "contradicted". In the sample run published July 22, 2026, the skeptic upheld all four confirmations, so none were flipped.